Claude Code is showing Inês a list of files it is about to replace or remove in her agency's published component library, and it is waiting for a yes. She does not recognize several of them and assumes she can roll back if something matters.

She can't. She is running `/design-sync` against an artifact that moved from standalone Claude Design, and that sync's changes to the artifact cannot be undone. If she is sure the current versions are unneeded, she confirms. Since she isn't sure, she makes a backup first:

1. Decline the sync.
2. Open the artifact's link and select **Duplicate** in the title menu.
3. If **Duplicate** is unavailable, ask the artifact's owner to duplicate it.
4. Run `/design-sync` again and confirm.